Seven people were interviewed about a scheduling-retaliation complaint at a retail chain. The lawyer running the inquiry wonders whether her report must weigh the believability of all seven, including a payroll clerk who only confirmed dates that nobody disputes.

It need not. In the memo template of the internal-investigation skill, from the employment-legal plugin in Anthropic's claude-for-legal repository, the Credibility Assessment is a standalone section. It addresses only witnesses whose credibility is determinative, which the template defines as cases "where the finding on an issue depends on which account is credited."

If the retaliation finding turns on whether the cashier or the store manager is believed, those two each get a subsection headed by name or role. The payroll clerk does not, because no finding depends on crediting that account over another.